On launch morning, a ticketing site's support assistant jumps from a trickle of traffic to a flood, and the Claude API starts answering with 429s. The developer checks the numbers and finds usage below the organization's rate limits.

A 429 `rate_limit_error` has several possible causes:

- The organization hit a rate limit.
- The organization reached its usage tier's monthly spend cap.
- A spend limit on the Claude Code workspace was reached.
- Usage increased sharply, which can cause a 429 even while under the rate limits. These are called ramp limits.

The launch-day surge fits the ramp limit case, since traffic rose abruptly without crossing a rate limit. The developer should still rule out the spend cap, because that 429 has no `retry-after` header and keeps failing until access resumes. Checking the error code in the response distinguishes the spend cap from a rate limit.